Hana coordinates technology for a university lab. A graduate student has moved to another project, and she needs to take him out of the old project's group while leaving everyone else in it.

Remove RBAC Group Member, one of the Claude API's organization endpoints, removes a User from an RBAC Group. The call uses the DELETE method, and its path carries two identifiers:

```
DELETE /v1/organizations/rbac_groups/{rbac_group_id}/members/{user_id}
```

In `{rbac_group_id}` Hana puts the ID of the old project's group, and in `{user_id}` she puts the ID of the student. Together they name the group and the one person to remove from it.

One condition limits the call. When an identity provider has provisioned a group (source type `"scim"`), its membership cannot be modified via the API. Should the old project's group be one of those, Hana cannot remove the student through this endpoint.